**For our roadmap, can I mark Legacy ZDR and HIPAA as "done" once we have Claude running in Microsoft Foundry?**

Mark both as conditional. On Claude in Microsoft Foundry, legacy zero data retention (Legacy ZDR) is offered only to eligible customers. Such a customer has to request it, and the request is subject to Anthropic's approval, so deploying Claude there does not give you the arrangement. HIPAA readiness, the arrangement for organizations that handle protected health information, has a condition of its own: Claude in Microsoft Foundry counts as an eligible service when you meet the HIPAA readiness requirements for Microsoft Foundry. The roadmap should show a request and approval step for Legacy ZDR and a requirements check for HIPAA readiness.